Waiting for a webhook is one way to follow a Zoom Scribe batch job, the other being to poll `/jobs`. To set up the webhook, the partner-built Zoom plugin's submit example includes two values in the job request: a `webhook_url` and a `secret`. It fills them with placeholders, `"webhook_url": "https://example.com/webhooks/scribe"` and `"secret": "replace-me"`. The part of the JSON body that holds the pair is the `notifications` object.